Doug Tallmadge is co-founder and CEO of Gradial, an AI-native platform whose agents execute operational marketing work for enterprise teams. In Anthropic's case study on Gradial's use of Claude Opus 4.7, he tied model reasoning to the scope of automation: "The better the model's reasoning, the more complex the tasks we can automate." He also said that, as Claude's reasoning improved with Opus 4.6 and 4.7, "Workloads that weren't feasible previously became possible."